# Decision guide: corporate identities for Claude Desktop on 3P with Google Cloud's Agent Platform

Your users sign in through Microsoft Entra ID, Okta, Ping or another identity provider (IdP), and you want them to use that identity in Claude Desktop on 3P with Google Cloud's Agent Platform (formerly Vertex AI). Two in-app routes do this. The question that separates them is whether you will give users Google identities.

## You don't want to provision Google identities

Use in-app Workforce Identity sign-in, the recommended route for users without Google accounts. Devices need no preparation, and users need no `gcloud` CLI, helper script or Google identity. Your work is as follows:

- Create a workforce pool in Google Cloud with an OIDC provider that points at your IdP.
- Grant the pool's principals the **Vertex AI User** role on the project.
- Register a native OAuth client for the app in your IdP.
- Set `inferenceVertexWorkforceAudience` (the provider's audience, `//iam.googleapis.com/locations/global/workforcePools/POOL/providers/PROVIDER`) and `inferenceVertexWorkforceOidc` (the registered OIDC client) in the managed configuration.

On first launch, users see a **Sign in with Google Cloud** page.

## You will provision Google identities backed by your IdP

Use in-app Google sign-in with Cloud Identity as a broker. This sign-in cannot be pointed directly at your IdP. It always opens Google's authorization endpoint, because the Agent Platform accepts only Google-issued access tokens. Cloud Identity lets users authenticate at Entra ID, Okta, Ping or an in-house SAML IdP instead of typing a Google password.

Set up SSO with a third-party IdP in the Google Admin console, and assign that SSO profile to the organizational unit holding your Claude Desktop users. Then provision the same users into Cloud Identity, through SCIM from your IdP or through Google Cloud Directory Sync, so that IAM grants resolve.